**Q: We call Claude through the Messages API and want it to use a vendor's MCP-compatible tools. What's the shortest route, and is it generally available?**

Use the MCP connector, and note that it is available in beta. MCP stands for Model Context Protocol, an open protocol that standardizes how applications provide context to large language models. The MCP connector is a Claude API feature that lets API users connect to MCP servers directly from the Messages API, so your team does not have to build an MCP client. It integrates MCP-compatible tools and services through the Claude API and supports features such as tool calling, which is the capability your vendor integration needs.